A market-research tool runs long competitor studies on Claude Managed Agents (beta). When a study stops because it has spent its allowance, an analyst approves more money, and the developer's code follows up by sending the agent a "please continue" note.

For work that the session budget paused, that note is unnecessary. The budget is the session's hard spend cap, and the way to resume is a session update that changes or removes it. Once the platform accepts the update, the paused work restarts by itself with no further action from the client. In Python, assuming the session has consumed less than $8 so far:

```python
client.beta.sessions.update(
    session.id,
    budget={
        "type": "limit",
        "max_list_cost": {"amount": "800", "currency": "USD"},
    },
)
```

The amount is in US cents, so `"800"` is $8. Every workflow run that the budget paused then gets a `workflow_run.status_running` event. A run paused by an interrupt is the exception and stays paused.